# The QuickDesign CLI: What It Covers

`@quickdesign/cli` is an npm package that provides a command-line interface to QuickDesign (quickdesign.io). Its README says it was built so that anyone, or any Claude Code agent, can drive the full QuickDesign stack from a terminal. A copy of that README sits in the `quickdesign` folder of Anthropic's GitHub repository anthropics/claude-plugins-community, a read-only mirror of the community plugin marketplace. That repository is marked deprecated: it will be archived and then deleted, and users are directed to claude.ai/plugins instead.

**Generation.** The tool produces AI images with Nano Banana and GPT Image, and videos with Sora 2, Kling and Seedance 2.0, including reference-to-video and UGC. One command covers the whole cycle: it starts the job, polls it, and saves the result to disk.

**Brand DNA.** This feature reads a website at two depths. The lighter option scrapes the site's colors, fonts and logo. The full extraction is streamed by Claude and covers the brand's voice, audience and offer:

```bash
quickdesign brand dna https://kizik.com
```

**Designs.** A user's saved creatives can be listed, fetched, downloaded or archived, and these commands go directly to PostgREST. The README's quickstart exports a Supabase key before using them:

```bash
export QUICKDESIGN_SUPABASE_ANON_KEY="<your supabase anon key>"
quickdesign design list --limit 10
quickdesign design download <id> -o ./out.jpg
```

**Output conventions.** The README calls the CLI "ship-ready" because of how it behaves in pipelines. Results go to stdout as JSON, diagnostics go to stderr, and commands return exit codes. A person reading output in a terminal can add the optional `--human` flag to get it pretty-printed.